**`required_scopes` in `AuthSettings`**

`required_scopes` lists the OAuth scopes that an access token must carry to use a server built with the Model Context Protocol (MCP) Python SDK. A token missing one of the listed scopes gets a `403` challenge. That differs from the `401` challenge, which follows when the server's `verify_token` method returns `None`. These settings require `mcp:tools`:

```python
AuthSettings.model_validate(
    {
        "issuer_url": "https://auth.example.com",
        "resource_server_url": "http://localhost:3000/mcp",
        "required_scopes": ["mcp:tools"],
        "validate_token_resource": True,
    }
)
```